**Context audit: what entered the window during one Claude memory tool exchange**

An audit of this kind asks, at each step, which text the model actually had to read. The subject is Anthropic's customer service example for the memory tool, a tool for Claude 4 and later models that keeps information in files between sessions.

**Before the first call.** Two XML files already existed in the memory directory. Their contents had persisted outside the conversation, and neither file occupied the context window when the user asked for help with a ticket.

**After call one, `view` on `/memories`.** A short listing entered the context. It named `customer_service_guidelines.xml` and `refund_policies.xml`.

**After call two, `view` on the guidelines file.** The contents of one file entered, as a header line and then numbered lines. Each number is padded with spaces and followed by a tab:

```text
"Here's the content of /memories/customer_service_guidelines.xml with line numbers:\n     1\t<guidelines>\n     2\t<addressing_customers>\n     3\t- Always address customers by their first name\n     4\t- Use empathetic language\n..."
```

**Never loaded in this exchange.** The text of `refund_policies.xml` stayed in storage. Claude went on to help with the response using the stored guidance on first names and empathetic language.

**Finding.** The exchange shows just-in-time context retrieval, the pattern in which an agent records what it learns in memory files and reads it back on demand. With two small files the saving is modest. The pattern is the better choice than loading everything up front when a long-running session would otherwise overwhelm the context window, or when the active context should stay focused on the current task. Knowledge can then keep growing across conversations without all of it being held in context.